**The project instructions file has grown too long**

Over a year, Hannah's backend team kept appending to the instructions that Claude Code reads each session. The file, checked into the repository, now runs to 600 lines and includes the entire API style guide.

That file is CLAUDE.md, and it should stay under 200 lines, since its content is part of every request. Reference material such as the style guide fits better in a skill, a markdown file of knowledge or instructions whose full content loads on demand. CLAUDE.md can keep a short rule like "follow our API conventions" while the skill holds the complete guide.

To find out what could be cut, Hannah runs this in Claude Code:

```
/doctor
```

The `/doctor` command gives trim proposals for a checked-in CLAUDE.md.